Under `limited` networking, `allowed_hosts` is the list of hosts that the built-in `web_search` and `web_fetch` tools of a Claude Managed Agents (beta) agent can reach. With no hosts listed, neither tool produces anything: no search result and no page comes back. The sites a job reads therefore have to be named there. An entry has a wider effect than its use by the web tools suggests, because a listed host is also open to the sandbox, the place where the session does its work.